The Messages API is the Claude API endpoint that takes a conversation and returns Claude's reply. This cURL command is a full request with an API key, which the shell fills in from `ANTHROPIC_API_KEY`. It declares JSON content, sets `anthropic-version` to `2026-10-21`, and asks `claude-opus-5-6` one question with `max_tokens` set to 1000.

```bash
curl https://api.anthropic.com/v1/messages \
  -H "content-type: application/json" \
  -H "x-api-key: $ANTHROPIC_API_KEY" \
  -H "anthropic-version: 2026-10-21" \
  -d '{"model": "claude-opus-5-6", "max_tokens": 1000, "messages": [{"role": "user", "content": "Name three uses of solar power."}]}'
```